Claude Desktop v6.28899.2 (2026-11-19) changed the permissions of files that Claude creates in Code sessions over SSH or WSL. Those files began to follow a stricter login-shell umask, the mask that limits the permissions of newly created files. The release carried a warning with the change: other accounts may be unable to read the files that Claude creates this way.